**`persistSession: false` and session stores (TypeScript Claude Agent SDK)**

`persistSession: false` turns off the local transcript writes of a session in the TypeScript Claude Agent SDK. A `SessionStore`, which mirrors transcripts to external storage, builds its mirror from those local writes, so the SDK throws at startup when the two are combined. The Python Agent SDK has no equivalent option.

```typescript
// Throws at startup: the options conflict
query({
  prompt: "Hello!",
  options: { sessionStore: store, persistSession: false },
});
```